Consider a finance colleague who is named as a test user for a Linked billing app on Claude Platform (beta) but isn't an administrator. They can still link an organization, provided they hold the Billing role in it, because linking accepts Admin or Billing. Testing and publishing from the developer's side is stricter: it calls for an app set up for Linked billing and the Admin role.